A solutions architect is sketching how a customer's request should travel through her company's system and what context the AI should receive along with it. Pendo's design for its Novus product is one pattern, as described by Chief AI Officer Zain Lakhani. Every time Pendo starts a customer workflow, it spins up a Claude Managed Agents session on the cloud. "We don't route through our own infrastructure for the intelligence anymore. We go directly to Claude," he said. The session is given a copy of the customer's question, the intelligence insights and what Pendo learned from past sessions, and Pendo pairs that with its own Pendo data. The session then returns results.